**Can I mute PR Steward everywhere and still unmute it per PR with a comment?**

*I assumed `@claude steward unmute` would override an account-wide mute.*

You can mute it everywhere, but the comment won't override that. To mute PR Steward, the agent for GitHub pull requests you open, on all of them, go to **PR Steward** in **Settings > Code** on claude.ai and turn on **Mute Steward's progress comments**. The switch doesn't show while the **Off** option is selected, so pick a different option first if you can't find it.

Muting begins the next time PR Steward starts on a pull request, and it then skips most progress-only comments. It stays muted even after you comment `@claude steward unmute`.